**Q: My colleague's MCP Inspector load test printed a neat coloured table in the terminal. How do I get that, and can I turn the colours off?**

Pass `--format text`, or leave `--format` off when stdout is a terminal. Either way, the MCP Inspector CLI writes the load-test summary to stdout as a short, readable table once the run ends. The table is in colour unless the `NO_COLOR` variable is set, so set that for plain output. mcpdo prints the same table.

```bash
mcp-inspector --cli <server> --method tools/call --tool-name search \
  --tool-arg query=mcp --load --load-duration 30 --format text
```

The Inspector's web client presents the summary differently: it renders it as tables in the page.